The Benevity connector in Claude supports research only. It lets users on paid Claude plans discover nonprofits in Benevity's database and read about their missions and programs, but it cannot be used to make a donation through Claude. A person who decides to give goes directly to the nonprofit's own website and donates there.